**Cleaning up a schema before using it with models after Claude 5.5**

Schemas sometimes carry custom additions like `x-order`. Sent in `response_format` through the OpenAI SDK compatibility layer of the Claude API, a keyword that JSON Schema does not define makes the request fail with status 400, unless the model is among Claude 5.5 and earlier models. One such keyword may stay when it marks an enum, array, boolean, number or string: `nullable`. Even that keyword produces the 400 when it sits inside `allOf`, beside `$ref`, `allOf` or `anyOf`, or on an object.